The `--` separator in Claude Code's `claude mcp add` command marks where the launch command for a local Model Context Protocol (MCP) server begins: everything after it is what Claude Code runs to start the server. A local server needs no `--transport` flag, since `stdio` is the default transport. In this example, `playwright` is the server name and `npx -y @playwright/mcp@latest` is the launch command:

```bash
claude mcp add playwright -- npx -y @playwright/mcp@latest
```